Henrik maintains a Model Context Protocol (MCP) server for an architecture studio. It shares both written briefs and PNG floor plans, and his shortcut has been to push every file's bytes into the same string field.

MCP schema version 2026-07-28 separates the two cases. The `text` field of `TextResourceContents` must only be set if the item can actually be represented as text, not binary data. The briefs qualify, and the floor plans do not. Binary data goes in `BlobResourceContents`, whose `blob` field holds a base64-encoded string representing the item's binary data:

```json
{
  "uri": "file:///example.png",
  "mimeType": "image/png",
  "blob": "iVBORw0KGgoAAAANSUhEUgAAAAEAAAABCAYAAAAfFcSJAAAADUlEQVR42mNk+M9QDwADhgGAWjR9awAAAABJRU5ErkJggg=="
}
```

Both types require `uri` and accept an optional `mimeType`. Henrik now branches on the file: `text` for the briefs, `blob` for the images.